**Just checking: with `/legal-response`, I get to see the draft before Claude suggests sending it, correct?**

Correct. The `/legal-response` skill in Anthropic's Legal Productivity Plugin, which generates replies to common legal inquiries from templates, gives Claude this instruction: "Always present the draft response for user review before suggesting it be sent". Because the rule says "always", it makes no exception by inquiry type, so a reply to a vendor question is shown for review just as a subpoena response is. The skill also warns that it assists with legal workflows but does not provide legal advice, and that generated responses should be reviewed by qualified legal professionals before being sent, especially for regulated communications.